# What the Compliance API covers, by customer type

The Compliance API is Anthropic's programmatic interface for security, legal, and compliance teams. These teams use it for three kinds of work: auditing activity, retrieving or deleting content, and feeding events into downstream tooling. Both Claude Enterprise customers and Claude Console customers can use it to read their organization's Activity Feed.

Claude Enterprise organizations get more than the feed. For them the API also reaches:

- the directory of users, roles, and groups across every linked organization;
- the effective settings in force for each organization;
- the chats, files, and projects held in claude.ai organizations;
- sessions in Cowork, Claude Code, Claude Science, Claude for Microsoft 365, the Claude add-ins for Google Docs, Google Sheets, and Google Slides, Claude in Chrome, Claude Tag, and the new projects experience.

The phrase "linked organization" comes from the structure of a Claude Enterprise tenant. Each tenant has a single parent organization, which is the top-level container that centralizes identity. Two kinds of organization link to that parent. In claude.ai organizations, users chat and store content. In Claude Console organizations, users manage Claude API workloads.

A Claude Console organization can also exist without any parent. Such an organization is called standalone, and it does not belong to a Claude Enterprise tenant. It authenticates to the Compliance API with Admin API keys. A Console customer therefore needs to know whether its organization is linked to a parent or stands alone, because only the linked kind is part of an Enterprise tenant.